Borrowing the look of Claude Code to make an agent interface feel familiar is ruled out for partners, even when every text label is acceptable. Graphics that imitate Claude Code cannot be included, and neither can ASCII art (pictures drawn with text characters) that carries Claude Code branding. The restriction comes from the branding guidelines for Claude Managed Agents, a beta feature, which cover visuals as well as names. Questions about a particular design go to the Anthropic sales team.